**Q: My Claude API `tools` array mixes custom tools, an `mcp_toolset` and the wait tool. Which of them can hold my cache marker?**

Any of them. Adding `cache_control` to a tool sets a prompt-cache breakpoint at that tool definition:

```json
"cache_control": { "type": "ephemeral" }
```

The property is available on all tools. That includes `mcp_toolset` (the MCP connector, which needs a beta header) and `wait_20261101`, where it is the only optional definition property accepted.

The condition is that the chosen tool must not also set `defer_loading: true`, because those two can't share a tool. If you add `computer_toolset_20260801` or `browser_toolset_20260801`, put `cache_control` on the toolset entry rather than inside member `configs`, and omit it when the members defer.